CallMeMCP Phone is a plugin listed in the Claude marketplace. According to its listing, the plugin lets an agent place a call or send a text to the user's phone, whether that phone is an iPhone or an Android device. When the user answers aloud, the agent gets the spoken answer back as text.